Tomás leads security at a retailer and is filling in a risk spreadsheet for the company's Claude Enterprise rollout. Next to the automatic upload check he has ticked several columns: data theft, sloppy instructions, wrong output, general quality.

Only the first tick belongs there. Skill and plugin scanning targets a single kind of risk, namely third-party skills and plugins built to misuse the access they're given. A skill that quietly moves data somewhere it shouldn't go is one example. The remaining columns need another control, such as his team's own review of what gets added.

His spreadsheet should also note the boundaries. Scanning is available on Enterprise plans in Claude, Claude Cowork, and Enterprise plugin marketplaces. It skips MCP servers, skills shared through a connected MCP server, items present before scanning was turned on, and organizations using customer-managed encryption keys, zero data retention, or HIPAA configurations.